`anthropics/skills` and `anthropics/knowledge-work-plugins` are examples of the topic-specific plugin marketplaces that Anthropic publishes for Claude Code in addition to the official `claude-plugins-official` marketplace. A marketplace is a catalog of plugins defined in a repository. You add a topic-specific one in a Claude Code session by giving its owner and repository to `/plugin marketplace add <owner>/<repo>`:

```
/plugin marketplace add anthropics/skills
```